**Why a Console tunnel never shows up in claude.ai**

Looking for your private Model Context Protocol (MCP) server among claude.ai connectors will fail if the tunnel came from the Claude Console, since such tunnels are not offered there; claude.ai needs a separate MCP tunnel in Claude Enterprise. MCP tunnels on Claude Platform, in research preview, serve the Messages API and Claude Managed Agents. Those two can reach the servers once your tunnel stack is connected and an active CA certificate is in place, which is the state called active.